The operations lead at a land trust wanted Claude to read from Slack freely, but didn't want every action in Slack to happen without a person checking first.

Connector controls in a Claude Team or Enterprise organization handle this. Connectors link Claude to systems like Slack, Google Drive or Microsoft 365, and Owners make the decisions about them. First, Owners choose which connectors are available at all. Second, they set what each connector may do, action by action, using three settings: always allow, needs approval or blocked. The operations lead, holding the Owner role, could always allow some Slack actions, require approval for others and block the rest. On Enterprise only, Owners can also decide which groups get which connectors. Someone with the Admin role can invite and remove people but needs an Owner for these settings.